**Want every Claude Code subagent on a single model, no exceptions from agent definitions. Possible?**

Yes, with `CLAUDE_CODE_SUBAGENT_MODEL_FORCE`. Setting it to `1` forces one model onto subagents, agent team teammates, and workflow agents. It requires Claude Code v2.1.257 or later.

```bash
export CLAUDE_CODE_SUBAGENT_MODEL_FORCE=1
claude
```

The reason this separate switch matters is that `CLAUDE_CODE_SUBAGENT_MODEL`, the variable that sets the default model for those agents, doesn't win on its own. Normally a model Claude passes when spawning the agent, or a `model` field in the agent's definition (`inherit` included), takes precedence over it. The force variable is what you set to change that order.